A plant manager in a machining shop wants to know where last week's comparison figures in her morning report come from. She suspects that someone copied them from last Tuesday's printed page.

The `daily-production-report` skill, in Anthropic's Claude for Manufacturing plugin, rules that out. The history for its week-over-week movers comes from one of two places, never from a prior report page. Inside Chain 3, the overnight run that produces the report before the morning meeting, the `morning-plant-pulse` skill hands over the stored day records. When the report skill is run alone, it compares only against earlier days that the exports in front of it cover, and it says that this is the basis. If she runs it alone on exports spanning two weeks, the comparison reaches no further back than those two weeks, and the report states that the exports are its basis.